A math homework helper on Claude Sonnet 4.6 gives the model a fixed reasoning budget before it answers. The developer also wants every answer to go through a calculator function and is wondering which model would let him require that call.

Changing models won't help. His reasoning setup is manual extended thinking, turned on with `thinking: {"type": "enabled"}`, and with it a tool call can't be forced on any Claude model. The `tool_choice` parameter, which controls tool calls, supports only `auto` (the default) and `none` in this mode, so `any` and `tool` are out.

The approach on the Claude API is to use `auto` and say in the prompt when to use the tool. Alongside his `calculator` definition in `tools`, the request includes:

```json
{
  "thinking": { "type": "enabled", "budget_tokens": 10000 },
  "tool_choice": { "type": "auto" },
  "messages": [
    { "role": "user", "content": "Use the calculator tool for all arithmetic. What is 150 times 50?" }
  ]
}
```